Thirty minutes is too short and six months is too long for a file expiry in the Claude Files API. The lower limit is one hour (3,600 seconds) and the upper limit is 90 days (7,776,000 seconds), both counted from when the file is uploaded. Fractions of a second are not allowed either. The setting that these limits govern is `expiresInSeconds`, which the Anthropic Java SDK exposes on `FileUploadParams.builder()`. The chosen value is final, and expiry is not a guaranteed-deletion control.

```java
FileUploadParams.builder()
    .file(Paths.get("/path/to/doc.pdf"))
    .expiresInSeconds(7776000L) // 90 days
    .build();
```